Rosa, a freelance web developer, already steers Claude Code from her browser, but her phone stays silent when a job ends. She has never configured alerts and wants the full list of steps.

Mobile push notifications work while Claude Code Remote Control is active. To set them up, Rosa keeps feature-flag fetching on and does the following:

1. Download the Claude app for iOS or Android.
2. Sign in with the same account and organization she uses for Claude Code in the terminal.
3. Accept the operating system's notification permission prompt.
4. Run `/config` in the terminal and enable **Push when Claude decides**, **Push when actions required**, or both.

The first option covers proactive notifications, and the second covers permission prompts and questions. Since Rosa belongs to several client organizations, step 2 deserves a check that both sides match.